# Troubleshooting: the LSP or Monitor tool is unavailable in Claude Code

`LSP` gives Claude code intelligence from a language server, and `Monitor` lets it watch things in the background. Each has conditions that can leave it inactive, absent, or failing.

**LSP never activates.** Check that a code intelligence plugin for your language is installed, because Claude Code holds the tool inactive until one is. Check the session type as well: plugin language servers aren't started in cloud sessions, so LSP is inactive there.

**Every LSP call on a file returns an error.** Claude Code returns an error result per call when it can't start that file's language server. The plugin provides only the server's configuration, so confirm that you installed the server binary yourself.

**Monitor is missing on Windows.** The tool is available there only with Git Bash installed.

**Monitor is missing on a cloud provider or with telemetry off.** Claude Code v2.1.310 or later is required on Amazon Bedrock, Claude Platform on AWS, Google Cloud's Agent Platform, and Microsoft Foundry, and also when `DISABLE_TELEMETRY` or `CLAUDE_CODE_DISABLE_NONESSENTIAL_TRAFFIC` is set. The minimum applies when feature-flag fetching is off.

**Monitor has been missing since the session began.** Look for a deny rule written `Bash` or `Bash(*)`. With such a rule present at startup, Claude doesn't have the Monitor tool.

**Monitor worked, then got refused.** On v2.1.319 or later, adding that same deny rule mid-session causes the next `Monitor` call that opens a WebSocket to fail with this message:

```text
Permission to use Monitor has been denied: it runs code as Bash does, and a rule denies Bash.
```